Daniel, the only admin at a small software firm, has been told to start collecting Claude Platform audit records by script. He doesn't know where to begin.

The tool for the job is the Claude Platform Compliance API, which gives admins programmatic access to audit logs. Anthropic describes three steps, in this order:

1. Contact the Anthropic account team to enable the Compliance API for the organization.
2. Once it is enabled, create an admin API key.
3. Use that key to query the activity feed endpoint, which serves the log of security-relevant events across the organization.

The first step affects what Daniel will be able to see. Logging begins once the API is enabled, and activities from before that point aren't available.